`dangerous-tool-use-2026-09-03` and `dangerous-tool-use-2026-10-15` are the beta values that appear in the `anthropic-beta` request header for the model provider's Auto mode review in Claude Desktop. Newer versions of Claude Code send the `2026-10-15` value. Any single request carries one value or the other, so an LLM gateway has to accept both and pass whichever it receives through unchanged.